Under every streamed reply, a gardening advice app prints a small label naming the model, and the label is hard-coded to Claude Sonnet 5.6. Since the team let the Claude API retry refused questions on another model, that label is sometimes wrong.

The retry feature is server-side fallback (beta header `server-side-fallback-2026-07-01`), and an application that streams with it can find out which model answered. The label should come from the response, as in Anthropic's example "Streaming a response with server-side fallback". Guessing is unreliable: with `"fallbacks": "default"`, the refusal's category selects the model, and Anthropic can change that routing.

Knowing the model doesn't reveal its settings. Apart from `usage.speed`, the response doesn't report what an attempt's settings resolved to. The feature is in beta on the Claude API and on Claude Models on Google Cloud (Anthropic managed).